An unexpected exploration path, in Agent Skill authoring on Claude Platform, means that Claude read the Skill's files in an order the author did not anticipate. It might indicate that the structure is less intuitive than the author believed. A missed connection is a different signal: Claude failed to follow a reference to an important file. In that case the links might need to become more explicit or more prominent. Both are hints to investigate while iterating on the Skill.